A handler for the Claude API's bash tool (`bash_20250124`), meaning the application code that runs the commands Claude requests, should filter commands with an allowlist. An allowlist names the executables that are permitted to run. The handler should also reject shell operators: `&&`, `|`, `;`, backticks and `$()`. A blocklist, which names only what is forbidden, is not sufficient protection, since the commands are untrusted model output.